# Choosing how to install `mcp-publisher`

The MCP Registry holds metadata about Model Context Protocol (MCP) servers, and `mcp-publisher` is the official command-line tool for publishing that metadata. The Registry is in preview, so breaking changes or data resets may occur before general availability. The tool comes as a pre-built binary or as a Homebrew install.

**If you use Homebrew,** one command is enough:

```bash
brew install mcp-publisher
```

**If you want the binary on macOS or Linux,** use the command below. It builds the archive name from your operating system and CPU architecture, extracts the binary, and moves it to `/usr/local/bin/` with `sudo`.

```bash
curl -L "https://github.com/modelcontextprotocol/registry/releases/latest/download/mcp-publisher_$(uname -s | tr '[:upper:]' '[:lower:]')_$(uname -m | sed 's/x86_64/amd64/;s/aarch64/arm64/').tar.gz" | tar xz mcp-publisher && sudo mv mcp-publisher /usr/local/bin/
```

**If you are on Windows,** PowerShell can pick `arm64` or `amd64`, download the matching archive, and extract the executable:

```powershell
$arch = if ([System.Runtime.InteropServices.RuntimeInformation]::ProcessArchitecture -eq "Arm64") { "arm64" } else { "amd64" }; Invoke-WebRequest -Uri "https://github.com/modelcontextprotocol/registry/releases/latest/download/mcp-publisher_windows_$arch.tar.gz" -OutFile "mcp-publisher.tar.gz"; tar xf mcp-publisher.tar.gz mcp-publisher.exe; rm mcp-publisher.tar.gz
```

The Windows route leaves one manual step. The macOS/Linux command relocates the binary for you, but this one does not, so move `mcp-publisher.exe` into a directory in your PATH yourself.

Whichever route you took, confirm the result the same way:

```bash
mcp-publisher --help
```

A correct installation prints the heading "MCP Registry Publisher Tool", the usage line `mcp-publisher <command> [arguments]`, and the list of commands. For detail on any one of them, run `mcp-publisher <command> --help`.